Checking a prompt with security tooling before Claude receives it became possible for Enterprise organizations through a beta that Anthropic announced on August 5, 2026. The announcement's headline reads "Your security tools can now check prompts before they reach Claude", and its text singles out data loss prevention tools as able to perform that check. The feature that provides this is called inference hooks.